**Q: I administer an Enterprise plan. Am I right that Claude Meetings stays off until an admin enables it, unlike on Team plans?**

You're right. On Enterprise plans, an admin turns Claude Meetings on, and can do so for all of the organization or only part of it. Team plans start from the opposite position: inviting Claude to meetings is available by default, and an admin can turn it off. That is how Anthropic described access when it announced the beta on November 12, 2026. The option to enable it for part of an Enterprise organization means you don't have to open it to everyone at once. Setup steps are in the Help Center.